**Q: Where can I actually run Claude Cowork? Desktop app only?**

You have more choices than that. Claude Cowork can be used in these places:

- **Claude Desktop** for macOS, Windows, and Linux (beta).
- **The web**, at claude.ai.
- **Mobile**, in the Claude app for iOS or Android.
- **The Claude in Chrome side panel**, which you open by clicking the Claude icon in your toolbar.

The side panel has a condition on Enterprise plans: an owner needs to enable both Claude in Chrome and Cowork in the cloud before you can use Cowork there. Turning on only one of the two isn't enough. Cowork itself comes with Pro, Max, Ultra, Team, and Enterprise plans.